The "Cowork on Windows" known issue came from a Windows update released September 8, 2026 (including KB5124008) that stopped Cowork from reaching files when it ran on a Windows PC, so tasks failed or the workspace did not start. It affected Cowork sessions running on the computer, Cowork on third-party inference deployments, and third-party Chat sessions using advanced file analysis. Cloud sessions and Claude Code, including the Code tab, were unaffected. Restarting or reinstalling Claude did not help. Microsoft's fix resolved it on September 14, 2026: install the latest Windows update and restart the PC.